Cybersecurity and biology or life sciences research is the purpose of the Mythos models in the Claude Messages API, and two of them come with access conditions. Trusted access programs are the route to `claude-mythos-5-1`, a model for cybersecurity and biology research. Verification programs are the route to `claude-mythos-5-2`, built for the most demanding cybersecurity and life sciences research. The `model` parameter also lists `claude-mythos-5` for cybersecurity and biology research.

```json
{
  "max_tokens": 512,
  "messages": [{"role": "user", "content": "Hello there."}],
  "model": "claude-mythos-5-1"
}
```